**We had an MCP deployment fail in production. Would that story be useful to anyone, and would it be recorded with our name on it?**

It would be relevant to the Model Context Protocol (MCP) Enterprise Interest Group, whose scope includes problem statements and use cases. The group documents enterprise pain points and production failure scenarios, and the failure scenarios are anonymized. The purpose is to build an evidence base for prioritizing specification work. Describe the failure in vendor-neutral terms and focus on the protocol-level pattern, because discussion of product-specific or vendor-specific solutions is outside the group's scope.